**Lab exercise: ordering the runs in a Claude effort sweep (Python)**

An effort sweep runs the same eval tasks at several effort levels of one Claude model. Effort decides how many tokens the model spends across thinking, text and tool calls, in proportions that vary by model. A lower level shortens each call by spending fewer tokens, at some cost in capability, while output speed stays about the same.

In the code below, `run_task` is your own harness function. It sends the Claude API requests with effort set explicitly, because defaults differ between models.

```python
# Blocked order: avoid for timing
for level in levels:
    for task in tasks:
        results.append(run_task(task, level))

# Interleaved order
for task in tasks:
    for level in levels:
        results.append(run_task(task, level))
```

**Step 1. Fill in `levels`.** Include only levels that the model accepts together with the `thinking` setting your code sends. Take levels from above the default as well as below it.

**Step 2. Use the interleaved order.** Seconds depend on traffic load, time of day and the network. Finishing one level before starting the next mixes those conditions into the comparison, and interleaving the levels in time spreads them across all levels.

**Step 3. Record calls as well as tokens.** When the task is an agent loop, the effort level usually changes how many calls are made, on top of the tokens per call. Have `run_task` return the score, seconds, tokens and call count for the whole task.

**Step 4. Price the higher levels.** For each level above the current one, compute the added cost per task and count it against the cost limit.